A smart-home troubleshooting bot's team finds a possible-misuse report about one reseller in its bucket. An engineer starts sketching an API call to submit the reply.

The report is a Safety Case from Enterprise Frontier Safeguards (EFS, beta), raised when automated review finds possible misuse. On Claude Models on Google Cloud (Google managed), the Safety Cases API isn't available, so the reply is a file. The team investigates the case found in `gs://YOUR_BUCKET/review-cases/` and then saves a response file in that same bucket:

```
gs://YOUR_BUCKET/review-responses/CASE_ID.json
```

`CASE_ID` is the value of the case's `id`, which on Google Cloud is a UUID without an `rvc_` prefix. The deadline is 7 calendar days, and Anthropic may take action if the team misses it.